One team pays the same input and output prices after adopting Claude Sonnet 5.6, and another pays more per token, yet both fix the same three things in their Messages API code. Each must stop disabling thinking, stop forcing tool use with `any` or `tool`, and stop editing earlier turns, because Claude Sonnet 5.6 returns errors for these. The team with matching prices came from Claude Sonnet 5, and its default effort drops from `high` to `medium`. The team with the higher rate came from Claude Haiku 5.5.